Cumulative totals cannot show which model request in a Claude Managed Agents session consumed the most tokens or benefited from the cache. That analysis needs figures for each request, such as the four counts shown here. The platform reports them when a model request ends, in the `model_usage` field of the `span.model_request_end` event, which exists to support cost tracking and efficiency analysis.

```json
{"cache_creation_input_tokens": 0, "cache_read_input_tokens": 6656, "input_tokens": 3571, "output_tokens": 727}
```